**Describing a list of tool calls to Claude in JSON**

For Claude to bundle several tool calls into one, it needs a schema that accepts a list of calls, each with a tool name and that tool's arguments. The JSON below does this with a required `invocations` array whose items require `name` and `arguments`, both strings. It comes from the "Claude with Amazon Bedrock" course on Claude Academy, where the resulting tool is called `batch_tool`.

```json
{
  "name": "batch_tool",
  "description": "Invoke multiple other tool calls simultaneously",
  "input_schema": {
    "type": "object",
    "properties": {
      "invocations": {
        "type": "array",
        "description": "The tool calls to invoke",
        "items": {
          "type": "object",
          "properties": {
            "name": {
              "type": "string",
              "description": "The name of the tool to invoke"
            },
            "arguments": {
              "type": "string",
              "description": "The arguments to the tool, encoded as a JSON string"
            }
          },
          "required": ["name", "arguments"]
        }
      }
    },
    "required": ["invocations"]
  }
}
```